**Q: Zoom's `phone:master` scope is read-only, correct?**

No. In the classic OAuth scope reference shipped with the partner-built Zoom plugin in Anthropic's knowledge-work-plugins repository, `phone:master` is described as "View and manage all sub accounts' Zoom Phone information", and its API list reflects both verbs. It contains read operations whose names begin with Get, List or Download, and write operations whose names begin with Add, Create, Update, Assign or Delete. For example, the one scope is associated with Get a user's profile, which reads data, Update a user's profile settings, which changes it, and Delete a phone number, which removes it. A token with `phone:master` can therefore modify sub accounts' Zoom Phone data as well as view it.